Marek leads developer tooling at an insurance software vendor and plans to make the company's model endpoint refuse most programs other than Claude Code. He doesn't want engineers interrupted mid-task on the day of the change.

The setting is `require_loaded_settings: true` in the Claude apps gateway, which returns `403` for model requests without a header that Claude Code sends after loading managed settings. Four steps come first, in this order:

1. Developers update Claude Code to v2.1.340 or later.
2. Developers update Claude Desktop to v18.57950.0 or later, and the gateway serves its configuration.
3. Marek adds `CLAUDE_CODE_GATEWAY_HINT_HEADERS: "1"` to `env` in each policy with Claude Code settings, then waits an hour so open sessions load it. Anyone on a version before v2.1.340 is prompted to approve the variable, and Claude Code exits on a decline.
4. He tells developers that `claude plugin eval` stops working.

Every gateway replica also needs v2.1.340 or later.